A craft brewery's developer is wiring chat commands for the agent job that drafts inventory summaries: new, edit, go, hold, resume and remove. Five commands map cleanly, and "remove" does not.

On Claude Models on Google Cloud (Anthropic managed), every deployment write route is a `POST` with its own IAM permission:

```
/v1/deployments                           deployments.create
/v1/deployments/{deployment_id}           deployments.update
/v1/deployments/{deployment_id}/run       deployments.run
/v1/deployments/{deployment_id}/pause     deployments.pause
/v1/deployments/{deployment_id}/unpause   deployments.unpause
/v1/deployments/{deployment_id}/archive   deployments.archive
```

Together with `deployments.get` and `deployments.list`, that makes eight deployment permissions, and none of them is a delete permission. The developer renames "remove" to "archive" and points it at the `/archive` route. All six write permissions are in `roles/claude.user` and `roles/claude.admin`, so the chat bot's identity gets the User role. The Viewer role has only the two read permissions.